A developer who sends only the type string when creating a Claude Managed Agents (beta) agent gets more than a plain agent. That agent can already start dynamic workflow runs, in which many agents work in the background, and it can delegate to subagents. It has no advisor model. The cause is the create-time defaults of the `multiagent_20261001` type, which is unavailable on Amazon Bedrock: an omitted `workflows` or `subagents` member counts as enabled, and an omitted `advisor` counts as disabled. This Python argument therefore leaves workflows on, although spelling out `"workflows": {"type": "enabled"}` is preferred:

```python
multiagent={"type": "multiagent_20261001"}
```